An MCP (Model Context Protocol) server tells a client how long a tool listing can be kept before re-fetching, much as an HTTP server does with `Cache-Control` max-age. In the 2026-07-28 schema, this duration is given in milliseconds and is only a hint: the client MAY cache the `tools/list` response for that long. The value goes in the `ttlMs` field of `ListToolsResult`, where `300000` means five minutes.